Moving a Claude Managed Agents (beta) agent from SDK code into a file doesn't require learning a second configuration shape for workflows. Take the Python argument that turns dynamic workflows on:

```python
multiagent={"type": "multiagent_20261001", "workflows": {"type": "enabled"}}
```

The file version nests those same keys as YAML:

```yaml
multiagent:
  type: multiagent_20261001
  workflows:
    type: enabled
```

Its place is the YAML frontmatter of the agent file that the `ant` CLI reads with `ant apply`. What goes there is the `multiagent` block, unchanged in structure from the API request.